Priya runs research for a small logistics firm. Every week an agent drafts a supplier comparison, and every week she sends it back with the same notes: a supplier was skipped, a figure has no citation, one section is thin. She could have written those notes before the agent started.

That is the sign that Outcomes, part of the Claude Managed Agents beta, suits the job. Outcomes fits when you can write down what good looks like, and attention-to-detail and exhaustive-coverage tasks are the clearest fit. Priya writes a rubric, a statement of what "done" means and how to verify it, and starts the loop with a `user.define_outcome` event. The platform provisions a second agent, the grader, which rereads the document after each writer turn and either passes it or returns a per-criterion list of gaps. The writer revises, up to a cap she sets.